Mei is a computer science student building a class project on her laptop. Her small server is meant to receive notifications when Zoom meetings start, but it runs only on her own machine, and Zoom has no way to reach it there.

A Zoom webhook subscription needs a `notification_endpoint_url`, an HTTPS endpoint that must be publicly accessible. For local development, the webhooks subscriptions reference in the Zoom plugin (partner-built/zoom-plugin in Anthropic's knowledge-work-plugins repository) recommends ngrok (https://ngrok.com/) to expose the local endpoint. Its example command is:

```bash
ngrok http 3000
```

With the endpoint exposed this way, Mei can enter the endpoint URL in her app's event subscription, choose events such as `meeting.started`, and test her handler while it still runs on her laptop.